The prospect summary template is a file in the prospect-intake skill of Anthropic's Claude for Financial Advisors plugin, stored at `skills/prospect-intake/templates/prospect-summary-template.md`. Its title reads "[Prospect Name] — What We Reviewed", and the line beneath carries the date the summary was prepared and the advisor's name. Three numbered sections follow:

```markdown
# [Prospect Name] — What We Reviewed
**Prepared:** [date] · **Advisor:** [name]

## 1. Accounts in Scope
## 2. Holdings Snapshot
## 3. Total Assets Under Review
```